**Passing one raw Zoom frame up to C#**

For a raw `YUVRawDataI420` frame from the Zoom Video SDK to reach WinForms code, native code first recovers the managed wrapper from its gcroot, the member that holds a managed reference, using `static_cast<ZoomSDKManager^>`. The test `if (handler && data)` guards against null values. The results of `GetYBuffer()`, `GetUBuffer()`, `GetVBuffer()`, `GetStreamWidth()` and `GetStreamHeight()` then go to `ConvertYUVToBitmap`, and `OnPreviewVideoReceived(bitmap)` raises the managed event. The Zoom plugin's UI Integration Guide places these steps in `VideoPreviewHandler::onRawDataFrameReceived(YUVRawDataI420* data)`.